Two features are on the roadmap for a moving company's quote assistant. One lets Claude read the firm's own rate sheet, and the other lets it look up current fuel prices online. The owner asks whether both cost the same to run.

On the Claude API, the answer depends on where the tool runs. The rate-sheet function is a client-side tool: the company's application executes it. Such a request is priced like any other Claude API request, from the total input tokens, including those in the `tools` parameter, and the output tokens generated. The online lookup fits web search, a server-side tool that runs on Anthropic's infrastructure. Server-side tools can add usage-based charges on top of tokens, and web search charges per search performed. The developer therefore budgets tokens alone for the rate sheet, and tokens plus searches for fuel prices.